**I assumed the feedback part of the Claude Cookbook tool evaluation was the agent grading its own answer. Is that right?**

No, the feedback is about the tools. The system prompt in the Claude Cookbook "Tool evaluation" notebook (Python, September 10, 2025) asks the agent to critique the tools it was given inside `<feedback>` tags. It comments on whether tool names are clear and descriptive, whether input parameters are well documented and required ones are distinguishable from optional ones, and whether each description accurately says what the tool does. It also reports errors met during use, such as a tool that failed to execute or one that returned too many tokens. The prompt demands specific, actionable suggestions, each with an explanation of why the change would help.